While building a parser for her research lab's Model Context Protocol (MCP) client, Mei needs to know what comes back when she asks a server for its parameterized resource patterns, how to find the next page, and which fields concern caching.

In MCP specification 2026-07-28, the example result of a `resources/templates/list` request looks like this, shortened to one template with two fields:

```json
{
  "resultType": "complete",
  "resourceTemplates": [
    { "uriTemplate": "file:///{path}", "name": "Project Files" }
  ],
  "nextCursor": "next-page-cursor",
  "ttlMs": 300000,
  "cacheScope": "public"
}
```

The templates themselves sit in the `resourceTemplates` array, and `resultType` is `"complete"`. `nextCursor` points to the following page. `ttlMs` and `cacheScope` are the caching fields. The values `300000` and `"public"` come from the example, so Mei's parser should read them from each response and not hard-code them.